Following one retry, Grace's scheduling bot booked the same meeting room twice, and the usage was higher than she expected. The first attempt had failed while the SDK was automatically continuing a reply that had stopped early.

The bot runs on a message thread (beta) in the Anthropic Python SDK, which keeps the conversation on the server. An automatic resume is a follow-up request that continues a stopped turn. After an automatic resume fails, or after the code leaves its stream, trying again starts the call over. Output is billed again, and tools can run again, so Grace's booking tool needs to cope with being invoked a second time.

Resumption tokens need care on a retry too. If she gave the thread a resumption token and the thread didn't keep her message, she has to pass the token again.